**Two modifiers, one click**

Holding Ctrl and Shift together while clicking takes a single call in Claude API computer use. The modifiers are joined by `+` in the click's input:

```json
{ "coordinate": [500, 300], "text": "ctrl+shift" }
```

Your application presses the keys for the click and lets go once it is done; the same applies to a scroll. A key that must stay down for a set time is the job of `hold_key`. This short-lived modifier input is the optional `text` parameter of `left_click` in `computer_toolset_20260801`, which recognizes `shift`, `ctrl`, `alt` and `super`, meaning Command or the Windows key.